**Q: How long are the lessons in AI Fluency for Scientists? Mostly passive?**

They are short and mostly active. Each lesson in the Claude Academy course AI Fluency for Scientists (beta) takes 2 to 7 minutes, and most of them are hands-on exercises that you carry out in Claude. As an example, the lesson "Come up with starting use cases for AI" takes 5 minutes: you answer three questions about your work, open claude.ai, start a new chat, send Claude a prompt containing your notes, and then write a two-line summary. The full course has 40 lessons and runs about 3 hours.